**Why a Markdown rule misses nested files**

A Claude Approvals rule meant for all Markdown files will skip `docs/guide.md` if its pattern is `*.md`, which reaches only the files sitting next to the `.claude` folder of the policy file. The pattern for every depth is `**/*.md`. Patterns under a rule's `paths` key are relative to the directory containing `.claude`, so `api/**` in `services/billing/.claude/approvals.yml` means files under `services/billing/api/`. Moving a file doesn't take it out of a rule's reach, since both the old location and the new location count.

```yaml
# services/billing/.claude/approvals.yml
    paths: ["api/**"]
```